**How to create and run a first eval suite for a Claude Code plugin**

You need Claude Code v2.1.269 or later (`claude --version` shows yours, and `claude update` upgrades it). You also need a plugin directory with a `plugin.json` or `.claude-plugin/plugin.json` manifest, or a skills-directory plugin.

1. Open a terminal at the plugin root and generate the cases:

   ```bash
   claude plugin eval init
   ```

   Answer `y` if it asks `Trust this plugin directory?`, which happens only when Claude Code doesn't already trust the directory.

2. Talk with Claude in the interactive session that opens. It reads the plugin, asks what a good result looks like, and proposes prompts that should trigger the plugin along with prompts that shouldn't. It then designs graders (pass/fail checks on the output), tries them once, and writes the files.

3. Leave the session with `/exit` or Ctrl+D when Claude says that the suite is ready. The plugin now has an `evals/` directory with one subdirectory per case, named after its prompt, and each case pairs a prompt that a user might type with one or more graders.

4. Run all the cases:

   ```bash
   claude plugin eval .
   ```

   The trust question doesn't come up again if you accepted it in step 1. Each finished run prints a line with its score and grader verdicts.

5. Open the results. The output ends with a `Report:` path of the form `evals/results/<timestamp>/report.html`. A `Published:` claude.ai URL follows only if your account can publish reports, and `--no-publish` keeps the report local.